**Q: Remove a user device from a Zoom Room via API. Which call?**

Send a `DELETE` request to the device's path under its room:

```http
DELETE https://api.zoom.us/v2/rooms/{roomId}/devices/{deviceId}
```

This Zoom Rooms API operation has the ID `deleteDevice` and is summarized as "Delete a Zoom Room user device". It takes two path values, the room's `roomId` and the device's `deviceId`. It is one of two operations filed under Zoom Rooms Devices in `rooms.md`, the endpoint inventory in the Zoom plugin's rest-api skill (anthropics/knowledge-work-plugins repository). That inventory says scopes are defined per operation and advises checking the Zoom API Hub operation page for the exact scopes before implementation.